Effort above `high` and a request with no up-front reasoning do not go together on certain Claude models. A developer who wants thinking off on the Messages API has to keep effort at `high` or a lower level, then send the `thinking.type` value that matches the model. The limit holds for `between_tools` on Claude Sonnet 5.5, and equally for `disabled` on Claude Haiku 5.5 and on Claude Opus 5.